**Telling which browser action a block requests**

To recognize a browser action in the Claude Messages API, read two fields of a block whose `type` is `"tool_use"`. The field `toolset_name` equals `"browser"`, and `name` holds the action, for example `"scroll"`, `"type"`, `"key"` or `"wait"`. The arguments sit in `input`, whose object type depends on that action, and the block also carries a string `id` and a `caller` (`ToolUseCaller`). Every action gets its own block type, so a scroll arrives as `BrowserScrollToolUseBlock`:

```
type: "tool_use"
id: string
caller: ToolUseCaller
input: BrowserScrollInput
name: "scroll"
toolset_name: "browser"
```